**The `Setup token:` prompt on Docker Compose**

The `Setup token:` prompt collects the token for Claude Enterprise MCP tunnel setup and hands it over as `API_TOKEN`. Use it on the first host, in the deployment directory, whenever setup needs a token or you received a new one.

```bash
(
  printf 'Setup token: '; read -rs API_TOKEN; echo
  export API_TOKEN
  docker compose run --rm -T -e API_TOKEN setup </dev/null
)
```

Setup writes its certificate authority (CA) and the proxy's server certificate to `data/`, keeping a CA that is already there. The final log line is `init completed successfully`.